**Worked example: finding `get_weather` without naming it**

This example traces one tool through the Claude Cookbook's Python recipe "Tool search with embeddings", published November 24, 2025, which uses `claude-sonnet-5-5`. The recipe's `TOOL_LIBRARY` lists 8 weather and finance definitions, each with a `name`, a `description` and an object-typed `input_schema` that holds `properties` and `required`. The first entry is:

```python
{
    "name": "get_weather",
    "description": "Get the current weather in a given location",
    "input_schema": {
        "type": "object",
        "properties": {
            "location": {
                "type": "string",
                "description": "The city and state, e.g. San Francisco, CA",
            },
            "unit": {
                "type": "string",
                "enum": ["celsius", "fahrenheit"],
                "description": "The unit of temperature",
            },
        },
        "required": ["location"],
    },
}
```

A helper named `tool_to_text` rewrites the definition as three lines, which are then embedded (converted into a vector that represents their meaning):

```
Tool: get_weather
Description: Get the current weather in a given location
Parameters: location (string): The city and state, e.g. San Francisco, CA, unit (string): The unit of temperature
```

Lookups go through one function:

```python
def search_tools(query: str, top_k: int = 5) -> list[dict[str, Any]]:
```

`query` describes the needed tool in natural language, and `top_k` sets how many of the best matches are returned, five unless stated otherwise. The returned list contains the most relevant tool definitions, each paired with its similarity score.

Calling `search_tools("I need to check the weather", top_k=3)` with all-MiniLM-L6-v2 embeddings ranked `get_weather` first (0.560), then `get_forecast` (0.508) and `get_air_quality` (0.401). The query never contains the string `get_weather`. Plain phrasing of this kind, "calculate investment returns" included, is how Claude can search instead of supplying exact tool names.